A customer who typed the wrong order number earlier in a chat doesn't need that message rewritten. Changing it would leave Claude's saved thinking mismatched with the conversation, and on some models, Claude Opus 5.6 among them, a 400 error can follow. Apps using the Claude API fix such mistakes by leaving the original message alone and sending the correct information as part of the following message.